**We run our own workers for a self-hosted environment and want a dashboard showing backlog. Is there an endpoint for that, and which credential does it take?**

Poll WorkQueueStats. For self-hosted environments in Claude Managed Agents (beta), this operation reports on the environment's work queue: its depth, pending items and workers.

```
GET /v1/environments/{environment_id}/work/stats
x-api-key: <key>
anthropic-version: 2026-10-21
anthropic-beta: managed-agents-2026-04-01
```

It authenticates with `x-api-key`, so put your API key in that header. The endpoint concerns self-hosted environments, the ones whose `config` is `{"type": "self_hosted"}`. From Python or TypeScript, the matching SDK method is `client.beta.environments.work.stats`.